**Q: Our firm has its own jargon and its own way of running things. Where do I find the LSEG and S&P Global plugins for Claude, and are we stuck with the plugins as shipped?**

Both partner-developed plugins, from LSEG and S&P Global, are in Anthropic's public finance plugin repository. That is the same repository that holds Anthropic's five finance plugins: financial analysis, investment banking, equity research, private equity and wealth management. You aren't limited to the plugins as shipped. Anthropic's "Cowork and plugins for finance" announcement gives two options: install the plugins directly, or use them as a starting point to customize for your firm's specific workflows, terminology and needs.